**`resources/` and `provider/` in the Anthropic Terraform provider's examples directory**

`resources/` and `provider/` are two folders inside the `examples` directory of anthropics/terraform-provider-anthropic. Their files are the snippets shown on the reference pages in `docs`. They sit beside `organization/` and `managed-agents/`, the folders that hold the complete, runnable example configurations of the Anthropic Terraform provider, such as `federated-ci` and `coding-agent`.